**Code review: filtering response blocks before saving them**

*A teammate's pull request drops `thinking` blocks and reformats `tool_use` blocks before the Claude reply goes back into `messages`. We call tools through the Messages API. Approve or reject?*

Reject that part. A Messages API response's `content` is an array of blocks, and besides text it can contain `thinking` and `tool_use` blocks. While tool use is under way, those blocks must return to the API in the `assistant` message exactly as they arrived, so neither removing nor reformatting them is allowed.

The fix is also less code: put the response's whole `content` array into the `assistant` message unchanged, then add the next `user` message. If the interface should show only text, filter a separate display copy and leave the history that you send to Claude intact.